The administrator of a news-translation service wants to link a Google Cloud bucket to Claude but can't find where in the Claude Console to begin.

She is looking for customer-owned storage, part of Enterprise Frontier Safeguards (EFS, in beta), which keeps a workspace's Sealed Safety Data in a bucket in your own cloud account. On Claude Platform, the entry point is **Connect storage**. It sits on the [Data retention](https://platform.claude.com/data-controls/retention) page of the Claude Console, with **Organization** selected at the top. There she checks whether **Google Cloud Storage** can be selected. If it can't, she should contact her Anthropic account team first, before starting even the first part of setup, which is checking her Google Cloud organization policies.